A math homework checker was tuned months ago on Claude Opus 5.5. The developer tried different amounts of reasoning, picked one that graded proofs well, and hard-coded it. On upgrading to Claude Opus 5.6, the plan is to carry that choice over untouched.

The request will be accepted, but the tuning may not transfer. The setting is effort, and both models have the same five effort levels with `medium` as the default. A given level, however, doesn't mean the same amount of thinking on Claude Opus 5.6 as on Claude Opus 5.5. Since the API returns no error for this difference, it shows up only in the application's results.

The recommended approach is to start at `medium` on Claude Opus 5.6 and test several levels on the product's own tasks. For the homework checker, that means running a set of real student proofs at each level and comparing the grading.